Identical savings did not mean identical quality effects in two Claude model upgrades that Anthropic tested on 44 support tickets. Claude Sonnet 5, succeeding Claude Sonnet 4.6, became 14% cheaper per ticket while its accuracy moved no more than noise would explain. Claude Opus 5 also became 14% cheaper and resolved 97% of tickets correctly instead of 92%, a gain whose 95% confidence interval runs from 3 to 8 points. The change in both cases was a prompt audit: stripping older-model patterns from the system prompt.